# Cost levers for agents on Claude Sonnet 5

What an agent on Claude Sonnet 5 spends depends partly on how the product around it is built. Two cases show this: the pattern of user turns in coding agents, and the size of images in computer use.

## Turn structure in coding agents

An autonomous, asynchronous coding agent gets one user turn and proceeds. An interactive, synchronous one takes several user turns as the work unfolds. Claude Sonnet 5 can use tokens differently, and behave differently, in these two arrangements. For coding products, the recommended route to both performance and token efficiency is `xhigh` or `high` effort, autonomous features such as an auto mode, and fewer required human interactions. Effort is the parameter that balances intelligence against token spend.

## Image size in computer use

Computer use is the capability in which Claude works from screen images to operate a computer. On Claude Sonnet 5 it functions across resolutions, up to a limit of 2576px / 3.75MP. The limit marks the largest supported input, and smaller sizes are practical:

| Image size | When it fits |
|---|---|
| 1080p | A good balance of performance and cost in Anthropic's internal testing |
| 720p or 1366×768 | Lower cost with strong performance, for particularly cost-sensitive workloads |

These sizes are starting points. A developer finds the ideal setting for a given use case by testing it directly, and experiments with effort levels can further adjust how Claude Sonnet 5 behaves during computer use.